**Q: New to writing mods here. Claude Code printed my mod's name and then "hooks module did not load:" with some text after it. What am I supposed to do with that?**

Read the text after the colon, because that's the reason. A line made of your mod's name, `hooks module did not load:` and a reason means Claude Code couldn't load the mod's hooks module. One example cause is that the module's top-level code threw an error. For a syntax error, the reason gives the file and the line.

Fix the error the reason names. When a mod's module fails, Claude Code skips it and the session continues, so the mod can look like it simply does nothing until you correct the problem.